**Porting a Python chatbot to Go. Python has `client.beta.messages.thread(...)` and `thread.send(...)` for Claude. Same names in Go?**

They differ a little. The Go SDK names the constructor `NewThread` and uses one params struct for creating the helper and another for each turn:

```go
thread := client.Beta.Messages.NewThread(anthropic.BetaMessageThreadCreateParams{...})
thread.Send(ctx, anthropic.BetaMessageThreadSendParams{...})
```

Fill in each `...` with your own fields. `Send` takes the context first, then a `BetaMessageThreadSendParams` value. Behavior matches the Python helper for message threads, the beta Messages API feature that stores a conversation on the server for a short time: the first turn creates the thread, and later turns send only the new messages. You need `github.com/anthropics/anthropic-sdk-go/v2` v2.2.0 or later, because earlier releases have no helper.